**`claude plugin validate`**

`claude plugin validate <path>` is a Claude Code shell command that inspects a plugin's files. It checks the manifest, the `plugin.json` file that names the plugin, along with the frontmatter of each skill, agent, and command file. On `Validation passed` it exits with code `0`. The `--strict` flag makes warnings count as failures as well:

```bash
claude plugin validate ./my-first-plugin
claude plugin validate ./my-first-plugin --strict
```